**Worked example: an intake conversation in /ip-legal:fto-triage**

An in-house lawyer starts a freedom-to-operate (FTO) triage, a first look at potentially blocking patents, using the ip-legal plugin from Anthropic's claude-for-legal repository:

```
/ip-legal:fto-triage
```

The skill instructs Claude to ask five intake questions in one batch and then wait. They cover:

1. The product, process or feature, described by its technical essence and not by its marketing pitch.
2. Technical detail, such as architectural diagrams, specs or a public product page.
3. Jurisdictions.
4. Known patents: a competitor's portfolio, a known SEP (standard-essential patent) pool, an NPE (non-practicing entity) letter, or something an engineer mentioned.
5. Timing relative to launch.

Suppose the lawyer answers the first question with only "an AI agent." The skill treats a description like that, or like "a database," as vague and tells Claude to push once: "Give me the technical essence — what does the thing do, how does it do it, and what's the piece you think might be novel? Patent claims live at that level."

Suppose the lawyer also skips the jurisdiction question. The triage then defaults to the US. The question asks where the product will be made, used, sold, offered for sale and imported because, as the skill notes, each of those is a separate infringing act under 35 U.S.C. § 271.

Finally, the lawyer says that launch is months away. The skill reads that as an early triage, with design-around still on the table. Had the product already been shipping, the skill would describe the work as being in "cover-our-downside mode." Neither answer changes the skill's standing limit, which is that it never concludes a product is clear to launch.